**Running a slash command with one key in Claude Code**

Claude Code can run `/compact` whenever `Meta+G` is pressed in the chat input. To set that up, add this line to the `bindings` map of a `Chat` block in the keybindings file:

```json
"meta+g": "command:compact"
```

The value is the command's name without the slash, prefixed with `command:`. This general action is written `command:<name>`, and it stays unbound until a keystroke is mapped to it.